Two developers at a museum audio-guide company compare screens. One sees a place to pick the company's own key in her Claude Platform workspace. The other, who works in a different workspace, finds nothing of the kind and suspects a browser problem.

What differs is data retention. The **Encryption key** setting belongs to customer-managed encryption keys (CMEK), and Claude Platform shows it only on a workspace that retains data. A workspace that doesn't retain data has no such setting at all, so reloading the page won't bring it up.

The second developer should select **Standard data retention** for his workspace first. Once the workspace retains data, it meets the condition for having the **Encryption key** setting.